**Ordering and latency of `load()` in `S3SessionStore`**

`load()` in the TypeScript Claude Agent SDK's reference S3 `SessionStore` adapter lists, sorts and concatenates part files, one of which is written by each `append()`. Their order comes from the client-side wall clock, so multiple writer instances with clock skew above 1 second may produce out-of-order results. Use NTP or a single writer per session. Beyond 1000 part files in a session, `load()` paginates correctly but its latency grows linearly, which makes periodic compaction worth considering.